While tidying up after a finished project, a team lead named Darnell finds old configuration files that still mention the hostname of an Anthropic tunnel his team has since archived. He wonders whether that hostname could be handed to some other tunnel one day, and also whether his team could get it back for a new one.

Neither will happen. The `domain` of a tunnel, the Anthropic-assigned hostname returned by the `anthropic_beta_tunnels` data source in the Anthropic Terraform provider (public beta), is globally unique and never reused, even after the tunnel is archived.

To match the old hostname to its tunnel, Darnell lists archived tunnels too, since they are excluded by default:

```hcl
data "anthropic_beta_tunnels" "history" {
  include_archived = true
}
```